The alts platform, for example CAIS or iCapital, is where the estate-and-tax-brief skill in Claude for Financial Advisors gets titling and beneficiary data for alternative investment positions. The skill warns that these positions are often held in a different entity or trust than the liquid book, so Claude should not assume the two match. An alts position may carry no account number. The skill therefore matches it to a custodian account by finding the same fund in the custodian's positions and the same owners.